The line that uploads finished seating plans for a theater's touring season never executes, although the agent completed every venue and the code says `break` in the right case. In TypeScript, a bare `break` inside a `switch` exits the `switch` alone. To read a Claude Managed Agents (beta) session while dynamic workflow runs (jobs the agent starts for many-piece work) progress, await the stream, await the send, and put a label on the loop:

```typescript
const openRuns = new Set<string>();
const stream = await client.beta.sessions.events.stream(session.id);
await client.beta.sessions.events.send(session.id, {
  events: [{ type: "user.message", content: [{ type: "text", text: task }] }],
});
loop: for await (const event of stream) {
  switch (event.type) {
    case "workflow_run.created":
      openRuns.add(event.workflow_run_id);
      break;
    case "workflow_run.status_ended":
      openRuns.delete(event.workflow_run_id);
      break;
    case "session.status_idle":
      if (openRuns.size === 0 && event.stop_reason.type === "end_turn") break loop;
      break;
    case "session.status_terminated":
      break loop;
  }
}
```

Plain `break` moves on to the next event, while `break loop` stops reading.